**Which content type should a style guide in Markdown get?**

A team keeps its writing style guide as an .md file and wants Claude to consult it in many Messages API requests. Including the text directly in each message works. Uploading once through the Files API also works, and later requests then point to the stored file from a `document` block. That block covers PDFs and plain text, so the upload has to state the plain-text MIME type outright, and that type is `text/plain`.